Chidi's error handler at a fintech startup logs only the HTTP status. When a call to retire an MCP tunnel fails with 403, the log gives him nothing more to go on, and he wants it to tell failures apart.

The Claude Admin API's beta Archive Tunnel endpoint, `POST /v1/organizations/tunnels/{tunnel_id}/archive`, has one error code of its own: `sandbox_egress_restricted`, sent with HTTP status 403. The code is found in the response body as the value of `error.details.error_code`.

Chidi should parse the body of a failed response, read that nested field, and record whether it equals `sandbox_egress_restricted`. His handler still needs a general branch, because the endpoint can also return the API's general HTTP errors. This endpoint is deprecated and will be removed after a migration window; its successor is `/v1/tunnels` on the Claude API.